**Q: Our agent uses async tools on the Messages API. When a background job finishes, we send a single user message with a short note and then the job's output as a tool result. We get a 400 saying `` `tool_result` blocks must come before other content ``. Do we have to lose the note?**

You can keep the note. The job's output is a late result, a `tool_result` sent after the call's first, running result. Because the note shares a `user` message with it, move that message's `tool_result` blocks ahead of the note:

```json
{
  "role": "user",
  "content": [
    {"type": "tool_result", "tool_use_id": "call_id_here", "status": "completed", "content": "Export finished: 120 rows."},
    {"type": "text", "text": "Please summarize the export."}
  ]
}
```

Replace `call_id_here` with the call's `tool_use` `id`. If the message has several results, put all of them before the text. An image needs the same placement.